**How to screen a task before delegating it to Claude Cowork**

Claude Cowork is the workspace in the Claude desktop app where Claude carries out delegated work. Austin Lau, growth marketing lead at Anthropic, published a five-item checklist in June 2026 for picking what to hand over. A task does not have to meet all five items, but a good candidate hits a few.

1. **Count the inputs.** Lau's item is "More than one thing goes in": multiple files, a whole folder, or a file plus connectors (links to apps you use). With a single input, chat probably handles it, though he says you should still experiment.
2. **Name the output.** "A file comes out" means a deliverable such as a doc, deck, spreadsheet or CSV.
3. **Check for repetition.** "You'll do it again" favors recurring tasks, which Lau calls the sweet spot because they can be scheduled to run. One-offs are fine too.
4. **Test your own judgment.** "You already know what good looks like" means you can tell in 15 seconds whether the result is right, wrong or 70% there.
5. **Locate the tedium.** When "The middle is the boring part", you think at the start (deciding what you want) and at the end (deciding if it is right). Extracting, compiling, reconciling and reformatting get handed off.

Lau's own reporting workflow shows the second and fifth items. Exporting data manually from Google Search Console yields one CSV per dimension by default. He instead has Claude Cowork connected to Google Search Console, where it pulls queries, countries and pages and reconciles them into a single sheet.